A company that runs one service through Microsoft Foundry and another through Amazon Bedrock (bedrock-runtime) can handle declined Claude requests with the same technique in both. The same holds on Amazon Bedrock, Claude Platform on AWS, the Claude API, and Claude Models on Google Cloud in its Google managed and Anthropic managed versions. On all seven, retrying a refused request on another model after `stop_reason: "refusal"` has stable status.